When a question matches two Zoom products at once, which one leads? A backend developer at a recruiting firm asks this after writing a query that mentions both "zoom mcp" and "list users".

The sample routing code in `zoom-general`, a skill in the partner-built Zoom plugin for Claude in Anthropic's knowledge-work-plugins repository, settles it by fixed priority. Here `s` holds the keyword signals that `detectSignals` found in the query:

```ts
function pickPrimarySkill(s: ReturnType<typeof detectSignals>): SkillId {
  if (s.meetingCustomUi) return 'zoom-meeting-sdk-web-component-view';
  if (s.mcp) return 'zoom-mcp';
  if (s.restApi) return 'zoom-rest-api';
  if (s.customVideo) return 'zoom-video-sdk';
  return 'zoom-general';
}

function buildChain(primary: SkillId, s: ReturnType<typeof detectSignals>): SkillId[] {
  const chain = [primary];
  if (s.oauth && !chain.includes('zoom-oauth')) chain.push('zoom-oauth');
  if (s.webhooks && !chain.includes('zoom-webhooks')) chain.push('zoom-webhooks');
  return chain;
}
```

His query raises the MCP and REST signals, and MCP is checked first, so `zoom-mcp` becomes primary. With none of the four signals, the fallback is `zoom-general`. `buildChain` then appends `zoom-oauth` and `zoom-webhooks` as secondary skills when their signals are present and they aren't already in the chain.